Leila, a platform administrator at a telecom operator, needs Claude Code to accept a cloud gateway that lives on public addresses the company uses internally. She finds it convenient to manage policy centrally, so she adds the address block to server-managed settings. Developers' `/login` attempts behave as though nothing changed.

The key that declares such blocks, `gatewayInternalNetworks` (Claude Code v2.1.268 or later), is managed-only and is read only from a source on the machine itself. Four sources qualify: `managed-settings.json`, the macOS plist, the Windows HKLM registry, and a policy helper. Claude Code ignores the key in server-managed settings and in HKCU, the per-user Windows registry. A developer's own user or project settings file can't supply it either.

Leila should deploy the key to each machine through one of the four qualifying sources.